TLS termination, the ending of an encrypted connection at a front-facing server, is the job assigned to a reverse proxy when a Zoom Team Chat or Chatbot integration goes to production. Running the app behind such a proxy is a recommendation rather than one of the basic requirements. It comes from the deployment guide in the team-chat skill of the partner-built Zoom plugin for Claude, hosted in Anthropic's knowledge-work-plugins repository.